**Decision guide: can and should your organization use Claude's smart reports?**

Anthropic announced smart reports in beta on September 10, 2026, for IT and admins. The questions below reflect the conditions stated in that announcement.

**Is the organization on an Enterprise plan?** The beta is offered on Claude Enterprise plans, so this is the first condition to check.

**Does the organization use customer-managed encryption keys, a HIPAA configuration, or Access Transparency?** At the time of the announcement, smart reports were not available with any of these three.

**Does the organization have zero data retention?** The stated exclusion here is narrower. Smart reports were not available for Claude Code in organizations with zero data retention. Claude Code is one of three products that a report can include, alongside chat and Cowork.

**Has an Owner enabled the feature?** Meeting the conditions above does not switch smart reports on. They remain off until an Owner of the organization turns them on.

**What is the report meant to inform?** If the goal is to understand how Claude is being adopted, the use matches the purpose Anthropic gives. If the goal is to evaluate an individual's performance or to make an employment decision, smart reports are the wrong tool: Anthropic says they aren't designed for those purposes and should not be used for them.